**New here. I copied `"async_tools": {"type": "enabled"}` into my deployment. What happens on a run where those tools aren't possible?**

That run fails with `session_creation_rejected_error`. In Claude Managed Agents (beta), the `async_tools` setting on a scheduled deployment gives each run's session async tools, which change how a client answers tool calls. A run that can't have them is recorded as a failed deployment run with that error type.

Unlike errors such as `environment_archived_error`, this one does not pause the deployment, so the schedule keeps firing and you should watch failed runs to notice it. If runs keep failing this way, update the deployment with:

```json
{"async_tools": {"type": "disabled"}}
```